Mei coordinates an after-school tutoring program and has spent three paragraphs trying to describe the layout of her attendance summary in words. The description keeps growing and still doesn't convey what the document looks like.

She can show it instead. In Claude.ai, Claude designs better workflow solutions when it works from real artifacts, meaning the actual documents and data a process uses. The most effective improvements come when Claude can see what the team is working with. Useful items include a sample report (anonymized), a template currently in use, and example data.

There are two actions to take. Mei mentions these items in her workflow improvement planning template, and she uploads the files alongside it when she brings the completed template back to Claude. She anonymizes the sample report before attaching it.